**Which self-hosted Managed Agents work endpoints do I call myself?**

*There seem to be endpoints for claiming work, keeping it alive, reading stats and stopping things. Which ones belong in my code when I run a self-hosted Claude Managed Agents environment with the worker helpers?*

Two groups of calls exist in this beta feature, and each has its own owner. Queue statistics and stop calls are yours: make them from your monitoring or operations tooling, authenticated with your organization API key. Claiming work items and keeping them alive is a loop that the worker helpers handle, so you don't call the claim and keep-alive endpoints directly.

In practice, a dashboard reads `GET /v1/environments/{environment_id}/work/stats`, an operator script sends `POST /v1/environments/{environment_id}/work/{work_id}/stop`, and the helpers on the worker do the rest. On Claude Models on Google Cloud (Anthropic managed), you write your own worker, which calls the Environments Work endpoints.